**Since /eval-builder in Claude Code is only a beta, it's open to everyone and doesn't eat into my usage, correct?**

Both parts of that are mistaken. As announced on December 14, 2026, `/eval-builder` is in beta for eligible Claude subscriptions, so access depends on having one of those subscriptions. It also draws on your usage in two ways. Building a test set, which the command assembles with you from old pull requests that introduced bugs you later fixed, counts toward your usage. Running evals, in which `/code-review` is run on each of those pull requests as it was at merge time, counts toward your usage as well.